A logistics dashboard extracts shipment details as JSON with Claude Opus 5.5. Its developer wants the primary model, or at least the backup, to be a newer one, and needs to know what makes that switch happen.

On the Claude API, a request that carries a structured outputs schema (a JSON schema that the response must follow) has a specific rule. It moves from Claude Mythos Preview or a model numbered 5.5 or lower to a later model only when the later model is named explicitly. There are two places to name it:

- In `model`, for example `claude-opus-5-6`.
- In a `fallbacks` entry, which is the server-side fallback setting.

Before naming it, the developer should check the schema for nonstandard keywords such as OpenAPI's `nullable`. Claude Opus 5.5 accepts most of these, while models later than 5.5 return an error.